**Q: If I hand Claude my team's own example comps sheet and tell it how I want things laid out, that beats whatever defaults the comps-analysis skill has, right?**

A: It does. The comps-analysis skill in anthropics/financial-services states that user-provided examples and explicit preferences always take precedence over its defaults. This fits the skill's core principle for comparable company analyses: keep the template principles of clear structure, statistical rigor and transparent formulas, but vary the execution according to context. In the skill's words, the goal is "institutional-quality analysis, not institutional-looking templates". Your example and stated preferences therefore rank above the skill's default choices.